For a laundry pickup service, Claude calls a scheduling tool with a bag count and a neighborhood. The C# developer wrote `tu.Input.bags`, as if the arguments were properties, and the build failed.

On the beta Messages endpoint of the Anthropic C# SDK, a tool call arrives as a `BetaToolUseBlock`, and its `Input` is an `IReadOnlyDictionary<string, JsonElement>`. Reading an argument takes two steps: index the dictionary by the argument's name, then call the `JsonElement` method that extracts the value in the wanted type.

```csharp
foreach (BetaContentBlock block in resp.Content)
{
    if (block.TryPickToolUse(out BetaToolUseBlock? tu))
    {
        int bags = tu.Input["bags"].GetInt32();
        string area = tu.Input["neighborhood"].GetString()!;
    }
}
```

`GetInt32()` suits the whole number and `GetString()!` suits the text. The keys `bags` and `neighborhood` are this app's own argument names, and `resp` is the `BetaMessage` from `client.Beta.Messages.Create(...)`.